The eval health audit checklist, `references/audit.md` in the eval-audit-and-sweep skill, comes from the "Picking the Right Model" workshop in Anthropic's cwc-workshops GitHub repository. One of its grader checks is "Atomic checks over holistic scores." When a grader assesses several independent properties, such as correctness, formatting and concision, the checklist advises scoring each as its own binary check instead of merging them into one number. It also prefers a separate, independent LLM call for each property. Its reasons are that separate checks are more reproducible, easier to calibrate and make failures diagnostic.